Helen inherited the Claude Desktop rollout at an engineering consultancy from someone who left few notes. SSH remote sessions to one server stop with "A required sandbox isn't available", and she wants to know what demands a sandbox in the first place.

The requirement has two possible origins. One is `sshHostSandboxUnavailable` set to `refuse` in the organization's configuration. The other is the `sandbox.failIfUnavailable` setting, which can be in any of these places:

* Claude Code settings on the host
* Server-managed settings
* A gateway's `code` settings
* A policy helper's output

If Helen doesn't find `refuse` in her configuration, she goes through those four places. Finding the setting isn't a reason to change it: the hint `Set sandbox.failIfUnavailable=false to allow unsandboxed execution`, which the card's details can show, switches the requirement off and shouldn't be followed.